**Claude Code throws SSL certificate errors on my work network, and I suspect our corporate CA. How do I find out what's wrong?**

Start with the error text itself. Claude Code 2.1.273 (September 15, 2026) improved the in-session SSL certificate and proxy connection errors so that they named the error code and said what to fix.

Your suspicion matches one of the covered cases. For a corporate certificate authority (CA) that isn't trusted, the fix named was the `NODE_EXTRA_CA_CERTS` environment variable. That was one example of the guidance, so a different certificate or proxy failure may point elsewhere; follow what your message names. If your error gives neither a code nor a fix, run `claude --version` to see whether the install predates 2.1.273.